**`/plugin install plugin@marketplace` in Claude Code**

This Claude Code command installs a named plugin from a named marketplace:

```
/plugin install plugin@marketplace
```

In Claude Code 2.1.232 (August 13, 2026), the command began refreshing the marketplace before it installs. As a result, a plugin that was only recently published installs without the user first running a manual marketplace update.